**Comparison: three kinds of MCP finding in Claude for Manufacturing onboarding**

The connector options step of the `onboarding` skill, part of the Claude for Manufacturing plugin, tells a plant which MCP (Model Context Protocol) servers exist for its systems. It treats a finding differently depending on where the finding came from.

| Finding | Test it must pass | What Claude is told to report |
|---|---|---|
| Registry entry | The system's row in the `custom-connector` skill's `reference/known-systems.md` is under "Vendor-published MCP — add via custom-connector" | That a vendor-published MCP exists, its address as the row states it, `custom-connector` as the route, and the row's notes quoted with nothing added |
| Search result, used when there is no registry row | It is on the vendor's own domain or linked from the vendor's own documentation | The vendor, the URL, the documentation page it came from, and any beta, preview or labs label in the vendor's exact wording |
| Third-party or community server | It is never recommended | Its name, with the label "unofficial, not recommended" |

The third row is disclosed on purpose. The skill has Claude name a community server so that nobody installs it under the impression that it was checked.

Four prohibitions apply whichever kind of finding turns up. The step does not recommend a third-party server. It does not report a system as connectable because a search result looked plausible. It neither attempts a connection nor takes a credential. It also does not describe setup steps for any system outside the four-row setup table, since that work belongs to `custom-connector` once the plant has chosen.